`user.message` events are refused with status 400 once a Claude Managed Agents session with async tools (beta, header `managed-agents-2026-04-01`) has reached its budget. The fix is to raise the session's budget or to remove it. When raising it, note that a Managed Agents budget amount is in cents, so "500" means $5.